# Questions and answers: which platform runs adaptive thinking for my model?

Adaptive thinking means that Claude chooses for each request whether to think and for how long. Support depends on both model and platform.

**Which Mythos models have it, and where?** The Claude API lists Claude Mythos 5.2, 5.1, 5, and Mythos Preview. Claude Models on Google Cloud (Anthropic managed) lists Mythos 5.2, 5.1, and 5. Both offer these through the Messages API and Managed Agents. Claude Platform on AWS lists no Mythos model.

**What do those three platforms share?** All three support the same 14 models outside the Mythos family, in both APIs: Claude Fable 5.2, Fable 5.1, Fable 5, Opus 5.6, Opus 5.5, Opus 5, Opus 4.8, Opus 4.7, Opus 4.6, Sonnet 5.6, Sonnet 5.5, Sonnet 5, Sonnet 4.6, and Haiku 5.5.

**I need Claude Opus 5.6 in Managed Agents. What are my options among them?** Any of the three works: the Claude API, Claude Platform on AWS, or Anthropic-managed Google Cloud.

**I need Claude Mythos 5.2 in Managed Agents. Does that narrow things?** Yes. It leaves the Claude API and Claude Models on Google Cloud (Anthropic managed).

**Is the feature eligible for zero data retention?** It is, with restrictions that apply to Covered Models. Adaptive thinking is eligible for HIPAA readiness as well.